Every night, a script at a craft brewery exports fermentation readings to a spreadsheet, and brewers upload it to claude.ai the next morning. By noon the numbers are stale. The live readings already sit behind a Model Context Protocol (MCP) server, but that server is reachable only on the brewery's own network.

An MCP tunnel in Claude Enterprise fits this case. It lets the brewery add its private MCP server to claude.ai as a custom connector that the organization's members can use. The brewery runs a tunnel stack, a few containers from Anthropic's published images, inside its network, and Claude's requests reach the server through that stack.

The feature requires the Claude Enterprise plan, and some compliance configurations rule it out. Anthropic turns tunnels on for each organization separately, so the first step is a request to the Anthropic account team.